**Concurrent calls and shared state with async tools**

Async tools in Claude Managed Agents allow several tool calls to run at the same time. The client should put slow tools in the background so that its loop goes on reading the event stream, and it must guard whatever those tools share.

```python
import threading

cache_lock = threading.Lock()

def store(key, value):
    with cache_lock:
        cache[key] = value
```

Here a Python lock protects a dictionary, `cache`, that two of the client's own tools might write to at once.